**The two arguments of `NewToolRunner`**

`client.Beta.Messages.NewToolRunner`, part of the Anthropic Go SDK's beta tool runner, accepts a `[]anthropic.BetaTool` slice first and an `anthropic.BetaToolRunnerParams` value second. The tools are therefore their own argument, apart from the message parameters that hold the model, the token limit and the conversation.

```go
runner := client.Beta.Messages.NewToolRunner(
    []anthropic.BetaTool{weatherTool},
    anthropic.BetaToolRunnerParams{
        BetaMessageNewParams: params,
        MaxIterations:        5,
    },
)
```

In this snippet `params` is an `anthropic.BetaMessageNewParams` built earlier.